**Q: Does the meeting prep in Claude for Financial Advisors only look backward at performance, or does it give me ideas to raise with the client?**

It includes forward-looking items. The `/pre-meeting` skill in Anthropic's plugin has a Planning Opportunities section for proactive topics: rebalancing, tax-loss harvesting, Roth conversion, RMD/QCD planning (required minimum distributions and qualified charitable distributions), 529 funding, beneficiary review and insurance gaps. The skill also checks the household's key dates against age milestones, such as 65 for Medicare. A household member who is at one of those milestones, or approaching one, is listed in this section as an opportunity.